About ninety seconds per finding is how long the Claude Security plugin's report spec expects its reader to spend deciding whether to act. The reader it has in mind is a busy engineer who owns the code that was scanned. Since a person reads this output directly, it is the only artifact of a scan composed as prose; the others are generated. In the Claude Code plugin, that prose document is named `CLAUDE-SECURITY-RESULTS.md`.